**I want one token script for several Claude Code marketplaces and plugins. How can it tell what it's being called for?**

Read the environment variables Claude Code sets for the `headersHelper` command (v2.1.238 or later), which prints the HTTP headers to send. The variables depend on where the helper is configured:

| Helper set on | Variables |
| :- | :- |
| Marketplace `url` source | `CLAUDE_CODE_MARKETPLACE_URL`, `CLAUDE_CODE_MARKETPLACE_NAME` |
| Plugin entry | `CLAUDE_CODE_PLUGIN_NAME`, `CLAUDE_CODE_PLUGIN_ARCHIVE_URL` |

Handle one gap: `CLAUDE_CODE_MARKETPLACE_NAME` is unset on the first fetch after a user adds a marketplace by URL, because that fetch is what supplies the name. A script that branches on the name should allow for it being absent, for example by using `CLAUDE_CODE_MARKETPLACE_URL` instead.